**Checking that a subagent finished its work**

A Claude Code plugin may need to confirm that a subagent actually completed its assigned task before it stops. Completeness checks for the main agent belong to the Stop hook, and the matching check for subagents has its own event, which fires at the moment a subagent considers stopping. Anthropic's hook-development skill, part of the plugin-dev toolkit, calls this event SubagentStop and describes it as "Similar to Stop hook, but for subagents."